**Note to a new teammate: three things our loop holds back, and one it never holds**

You asked why our Messages API loop sometimes sits on data that is ready to send. The agent runs on `claude-opus-5-6` with async tools: a slow custom tool gets a `tool_result` with `status: "running"` first and its outcome, the late result, afterward. We also use the MCP connector and a server tool. A response can contain an `mcp_tool_use` or `server_tool_use` block that has no result yet, and that changes what may go next.

First, on `stop_reason` `pause_turn` we hold back the whole `user` message. We append the paused response to `messages` and send the request with nothing after it.

Second, we hold back late results during that pause. The API would accept one, so you won't see an error if you try it. The trouble is how it can be read: Claude might take it for text inside the other tool's output, mention it to the user, and wait. We send it after the next response that isn't paused.

Third, we hold back what the user types. As long as a server tool call, an MCP connector call, or a run of Claude's code from programmatic tool calling is unfinished, a `user` message can have only `tool_result` blocks. The text stays in our queue until a response leaves none of these open.

The thing we never hold is a wait call in a `stop_reason: "tool_use"` response that has such an open block. Normally, when Claude calls the wait tool, we leave it unanswered until a job finishes. Here that would backfire, because the API runs the open server tool or MCP call only when our next request arrives. Every minute spent holding the wait call would postpone that call too.